**Asking Claude Code for an Endor Labs scan or setup**

To run a security scan on a codebase, a Claude Code user can type "scan this project for vulnerabilities". Getting started with Endor Labs credentials is done with "install and authenticate with Endor Labs", while "set up endorctl" installs and configures endorctl, the Endor Labs command-line interface. These are suggested prompts to try after installing the Endor Labs Agent Kit plugin.